A new version of a Terraform-managed Claude skill holds only the files that the configuration lists, so an undeclared file is absent from it. For that reason the configuration must list the whole skill. The layout is fixed too: a single top-level directory holds everything, with `SKILL.md` at its root. In the Anthropic Terraform provider, each file is listed in its own `file` block inside the `anthropic_beta_skill` resource, as with this supporting file in a `sql-style` directory:

```terraform
file {
  path    = "sql-style/conventions.md"
  content = "- lowercase keywords\n- one clause per line\n- prefer CTEs\n"
}
```